An application built on Claude has two populations to think about: teammates who belong to the Anthropic organization, and end customers who use the finished product. Teammates are organization members, handled through the Admin API's member, role and invite endpoints under `/v1/organizations/*`. Profiles for end customers are handled elsewhere on Claude Platform, by a separate API called User Profiles, so the Admin API is the wrong place to look for them.